**A bill that jumped after adding backup attempts**

A team's Claude API spending climbs once it begins launching duplicate attempts for slow tasks. Two things are worth inspecting. One is the proportion of tasks still running when the duplicate is triggered, because each of them is charged for another attempt and the total grows with that proportion. The other is whether the losing attempt is cancelled or left to run, as cancelling it lowers the charge. Those two factors shape the extra cost of hedged requests.